# Code review: desktop tool keys in `managed-settings.json`

This draft configures the Claude desktop app for an organization whose managed settings require the Claude Code sandbox, with `sandbox.enabled` set to `true` and `sandbox.allowUnsandboxedCommands` set to `false`. The author wants Claude's iOS Simulator tools on and its tools kept off external web pages.

```json
{
  "allowMobileSimulatorToolsOutsideSandbox": "true",
  "browserExternalPageTools": "off"
}
```

**Line 2: wrong type.** Only the Boolean `true` takes effect, so the quoted string does nothing. As with the unset default, Claude's simulator tools can then be off where the sandbox is required. Remove the quotes, and confirm that the trade-off is accepted: builds and apps Claude starts with these tools run outside the sandbox. The key needs Claude Desktop v5.1231.0 or later.

**Line 3: unrecognized value.** The value is `"disabled"`, and the desktop app also accepts `"disable"`, in either letter case. With `"off"`, Claude's tools stay on for external pages in the Browser pane, just as when the key is unset, and a warning is logged because the string is non-empty and matches neither accepted value.

**Line 3: confirm the intent.** `browserExternalPageTools` restricts only Claude's tools. If people should lose external sites in the Browser pane too, the key to set instead is `disableBrowserExternalNavigation`.

The corrected file:

```json
{
  "allowMobileSimulatorToolsOutsideSandbox": true,
  "browserExternalPageTools": "disabled"
}
```

Test the change in the desktop app, since the terminal CLI ignores both keys.